**Fable and Mythos 5.1 and 5.2 executors side by side**

Claude Fable and Claude Mythos 5.1 and 5.2, as executors (request `model`) in the Claude API's advisor tool (beta), consult only Fable or Mythos advisors (tool `model`):

| Executor | Valid advisors |
|---|---|
| `claude-fable-5-1`, `claude-mythos-5-1` | `claude-mythos-5-2`, `claude-fable-5-2`, `claude-mythos-5-1`, `claude-fable-5-1` |
| `claude-fable-5-2`, `claude-mythos-5-2` | `claude-mythos-5-2`, `claude-fable-5-2` |

For the 5.2 executors, any other advisor returns a 400, and the 5.1 models are no exception. All four executors reject forced `tool_choice`.